A policy manager at a university asks for a fix to one clause and hopes the rest of the document comes back untouched, since every changed line has to be reviewed.

The `policy-redraft` skill, which drafts proposed policy fixes in the regulatory-legal plugin of Anthropic's claude-for-legal repository, has a scope rule for this. If a section of the policy isn't affected by the gap, meaning the shortfall between the policy and the rule, Claude is told to leave it alone. The skill gives two reasons. A redraft that touches sections outside the gap looks like the AI opined on things it wasn't asked to opine on, and it makes the review harder. Under that instruction, the marked-up text he receives covers only the affected sections.